Threads in a Claude Managed Agents multiagent session (beta) are all covered by the vault credentials supplied at session creation through `vault_ids`. A vault holds an end user's stored credentials for third-party services. Coverage of every thread comes with a condition for MCP access: an agent authenticates with those credentials when its own definition declares the MCP server that the credential matches.